**Evidence that survives a missing header**

Some Claude API responses that drop a thinking block arrive with no explanation attached, since the unpublished `anthropic-thinking-prefix-mismatch` header can be missed on streams and may not pass through a partner cloud's proxy. An app on Claude Mythos 5.2 can still find where preserved thinking broke if it hashed three things on each call: `system` in canonical form, `tools` keyed by name, and the `messages` preceding every replayed thinking block. The request whose hash differs is where bound content changed. This client-side digest is logged alongside all `input_transformations` entries and the header when it does show up.